**Q: Which beta headers go out when Terraform reads `anthropic_beta_deployments`, and how do I add one?**

The data source, part of the Anthropic Terraform provider (`anthropics/anthropic`), always sends `managed-agents-2026-04-01` in the `anthropic-beta` header, so you don't need to list that value yourself. Any values in the provider's own `betas` setting are sent too. For further values on this data source, set its optional `betas` argument, a List of String:

```hcl
data "anthropic_beta_deployments" "all" {
  betas = var.extra_betas
}
```

Those values are additions. They go out alongside `managed-agents-2026-04-01` and the provider's `betas`, and they do not replace either.